Overnight logs from a city council newsletter service show a crash. The service summarizes long meeting transcripts with `claude-haiku-5-5`, picks up unfinished answers where they paused, and assumed that every cut-off answer would include a handle for continuing. This one didn't.

The service uses Resumable Messages on the Claude API (beta, header `resumption-2026-10-08`), where the handle is a resumption token. A response can stop without one. With `stop_reason` set to `max_tokens`, `server_timeout` or `pause_turn`, `stop_details.resumption` can have another type, such as `unavailable`. A `model_context_window_exceeded` stop is another no-token case. Such a turn can still be continued, and Anthropic's troubleshooting guide for Resumable Messages gives the steps.

This Python check on the parsed JSON response separates those cases from a normal ending such as `end_turn`:

```python
resumption = response["stop_details"].get("resumption") or {}
has_token = resumption.get("type") == "available"
cut_off_without_token = not has_token and response["stop_reason"] in (
    "max_tokens", "server_timeout", "pause_turn", "model_context_window_exceeded",
)
```